**`--max-items` and `--limit` look like duplicates to me. Which one gives me just the first 20 agents?**

`--max-items`. List endpoints in the Anthropic CLI (`ant`) auto-paginate, and the two flags control different things. `--max-items` caps the total number of results the command returns. `--limit` only sets the server page size, so it does not bound the total.

```sh
ant beta:agents list --max-items 20 --format json
```

The `--format json` part has a purpose here. At a terminal with no `--format`, a list command opens the interactive `explore` TUI, and `explore` ignores `--max-items` on lists and streams. In a script, read the list with `--format jsonl`.